A corporate strategy manager tracking a rival cares less about total sales than about which of its divisions bring in the revenue each quarter.

The `earnings-preview-single` skill in the S&P Global plugin (anthropics/financial-services) collects that breakdown in Phase 5. Claude calls `get_segments_from_identifiers` with `segment_type="business"`, `period_type="quarterly"` and `num_periods=8`, which covers eight quarters of business segments. It then immediately writes the data to `/tmp/earnings-preview/segments.csv`, with the columns ticker, period, segment_name, revenue and source. The skill's example uses ticker D:

```
ticker,period,segment_name,revenue,source
D,Q3 2025,Dominion Energy Virginia,3311000000,get_segments_from_identifiers(identifier='D',segment_type='business',period_type='quarterly')
```

Each row holds one segment's revenue for one quarter, and the last column names the function call that returned it. Segment growth is calculated from this file in Phase 6.